Cortex Analyst is the Snowflake product into which Claude was integrated. Snowflake made that choice after evaluating multiple AI models, and Anthropic's case study on the company gives the reason as Claude's performance in reasoning and coding, which it calls exceptional. The model Snowflake named when describing what impressed it was Claude 3.5 Sonnet.